Advertising on ChatGPT or running OpenAI ads is a request covered by one part of the AdWhispr Ads & Marketing Agent plugin. From chat, a user can launch and manage ChatGPT ads (OpenAI Ads), which take the form of chat-card ads using context-hint targeting inside ChatGPT. The plugin's Claude marketplace listing gives this item the name chatgpt-ads.